**How do I split Claude Code cost by main conversation, subagents and mods?**

*Is there an attribute on `claude_code.cost.usage` that says what part of Claude Code sent the request? I see `plugin_model_complete` and don't know what it is.*

Group by `query_source`, which names the category of subsystem behind each request. It takes five values: `"main"`, `"subagent"`, `"auxiliary"`, `"plugin_model_complete"`, and `"plugin_model_classify"`.

The two `plugin_model_*` values identify requests made by a mod through its model calls: `$.model.complete` is reported as `"plugin_model_complete"`, and `$.model.classify` as `"plugin_model_classify"`. Claude Code has counted those mod requests only since v2.1.324, so the total in your OpenTelemetry backend can step up when you upgrade from an earlier version.